A finance director is deciding whether department heads should be allowed to question company figures through an assistant. His two worries are whether the assistant can explain how a number was built, and whether a marketing lead could end up seeing figures that her login does not show her.

The Abacum plugin's listing in the Claude marketplace addresses both. It says the plugin gives Claude governed access to actuals, budgets, forecasts and scenarios, "plus the model logic behind every number," so the logic is within reach along with the figures. On the second worry, the listing states: "Claude can only reach what your Abacum user can see." The marketing lead's questions would therefore be limited to the data that her own Abacum account has access to.